Months of stored API responses sit unread at a community radio station, whose show-prep assistant on Claude Fable 5.1 re-renders its system prompt between turns. The engineer wants to know whether that habit already causes rejections.

The stored responses can show whether the preserved-thinking check, which matches each replayed `thinking` block against the `system` prompt, `tools` and earlier messages, is being enforced. There are two signs to look for. Some requests may have received 400s from this check. Alternatively, requests sent with only the `thinking-binding-controls-2026-08-01` beta header (no `prefix_mismatch_behavior` field) that got no error list one `thinking_mismatch_allowed` entry for each block that failed.

Status codes are no guide for any work submitted through the Message Batches API, which returns 200 either way. On Claude Fable 5.1 with the field unset, past results also promise nothing about later requests.